**New to this: when my browser driver finishes an action, what does Claude actually get back?**

That depends on what your method returns. With the beta browser toolset class in Anthropic's Python and TypeScript SDKs (`BetaAbstractBrowserToolset20260801`), the return value of a member, meaning one browser action in your driver, determines what Claude reads.

If the call succeeds, the result finishes with a `browser_state` block. The SDK builds that block from your driver's state report, which comes from `_browser_state` in Python or `browserState` in TypeScript and describes the open tabs and recent changes. If the call produces an error result, no `browser_state` block is attached to it.